**I figured version control needed its own dedicated integration before Claude could commit anything. True?**

The bash tool already covers it. Git operations are one of its common development patterns, and Claude can request a command such as this one:

```bash
git status && git add . && git commit -m "message"
```

Claude doesn't execute the command itself. It sends the command in a `tool_use` block, your application runs it in the persistent bash session it owns, and the output goes back in a `tool_result` block. In long-running agent workflows, Git can also serve as a checkpoint-and-recovery mechanism, giving the agent saved points to return to. The session can't answer password prompts or open `vim`, so any Git command that waits for input on stdin won't work there.